**Design note for owners: oversight of skills in a Claude Team or Enterprise organization**

Skills add specialized knowledge and workflows to Claude. They reach members through several routes, each with its own controls.

**Provisioning.** An owner can provision a skill for all users. It shows up in members' Skills lists with a team indicator, and members can toggle it on or off. With skills enabled for the organization, members may also turn on example skills and upload personal ones.

**Visibility of uploads.** A member's uploaded skill stays hidden from colleagues until it is shared. Admins can see its name and sharing status, and on Enterprise plans the organization can download its files with an Enterprise Admin API key.

**Sharing policy.** The toggles are on the "Policy" tab of Organization settings > Plugins & skills, and at least one must be enabled for members to get a "Share" button. Skill sharing starts on for Team plans and for Enterprise plans that haven't set a skills preference. It starts off, as do skills themselves, under HIPAA readiness or other regulated configurations. Sharing with groups is Enterprise only and off by default. Under custom roles, a member's role must include the Share skills with groups capability.

**Publishing.** Members submit skills to the organization's library with "Publish to org." If review is required, the author proposes Available to install, Installed by default, or Required, and may attach release notes. An owner, or someone permitted to review requests, can override the proposal and decides whether everyone or specific groups get the skill. Without required review, the skill is published and anyone in the organization can install it.

**Scanning.** When security scanning is on, a published skill isn't listed for others before it passes, usually a matter of a few minutes.